**`npm pack --ignore-scripts` and npm-sourced Claude Code plugins**

`npm pack --ignore-scripts` became the way Claude Code fetched plugins installed from an npm source, as of version 2.1.275 on September 17, 2026.

```
npm pack --ignore-scripts
```

Along with the new fetch command, these plugins were integrity-verified. The result of the change was that a package's install scripts no longer ran when the plugin was installed. It applied to plugins whose source is npm.